**Q: I'm sketching out my first Zoom Rivet app and want the big picture. How do the pieces talk to each other?**

In the architecture that the Zoom plugin's rivet-sdk skill describes, your Rivet app is a Node.js/TypeScript application with the Zoom Marketplace app configuration on one side and the Zoom APIs on the other. OAuth install and token exchange take place between the Marketplace app configuration and your app, and webhooks arrive at your app as `POST /zoom/events`. Inside the app are the Rivet module clients, each exposing two things: a `webEventConsumer`, which is where you deal with events, and `endpoints.*`, the REST wrappers that call the Zoom APIs.